**I heard Zoom deprecated JWT. So my Meeting SDK bot should stop generating JWT signatures, right?**

No, keep generating them. Two different things share the name JWT, and the bot authentication reference in the Zoom plugin (part of Anthropic's knowledge-work-plugins repository) calls mixing them up "the #1 source of confusion."

The JWT App Type was a kind of Zoom app used for REST API authentication. That is what was deprecated, with migration to Server-to-Server OAuth. The JWT signature is a token generated from your SDK credentials to authenticate the Meeting SDK, and it is still required and not deprecated. The deprecation of the app type has no effect on the Meeting SDK, so your bot still needs a signature for SDK authentication.